# Comparing Neighboring Principles in the Slash Command Marketplace Guidance

Several principles in the marketplace guidance of the plugin-dev plugin's command-development skill (anthropics/claude-plugins-official) sound alike but sit in different groups. The groups are Distribution Design, Marketplace Success and Quality Standards, and all apply to Claude Code slash commands distributed to other users.

**Reliable versus Tested.** Both mention edge cases. Reliable, under Marketplace Success, means "Tested thoroughly, handles edge cases." Tested, under Quality Standards, means the command works in real environments with edge cases handled. The first stresses thoroughness, and the second names real environments.

**Helpful versus Complete.** Documentation links this pair. Helpful, a Distribution Design principle, asks for excellent docs along with clear errors and good defaults. Complete, a Quality Standard, asks that the command be fully documented and that all of its features work.

**Forgiving versus Secure.** Forgiving (Distribution Design) concerns the person running the command: the author anticipates user mistakes and handles them. Secure (Quality Standards) concerns the command's own conduct: it has no vulnerabilities and performs safe operations.

**User-focused versus Ethical.** Each puts users first in a different way. User-focused, under Marketplace Success, means great UX and responsiveness to feedback. Ethical, under Quality Standards, means respecting privacy and user consent.

**Maintainable versus Performant.** Maintainable (Marketplace Success) looks at the command's life after release, requiring versioning, regular updates and support. Performant (Quality Standards) looks at how it runs, requiring reasonable speed and efficient use of resources.

| Principle | Group |
|---|---|
| Forgiving, Helpful | Distribution Design |
| Reliable, Maintainable, User-focused | Marketplace Success |
| Complete, Tested, Secure, Performant, Ethical | Quality Standards |